**Installing a plugin by default while letting users opt out**

Some organization plugins should be present from the start but shouldn't be forced on people who don't want them. In Claude Desktop on 3P, a plugin deployed through the system-wide `org-plugins/` folder can behave this way: it installs with no action from the user, and if that user later uninstalls it, Claude Desktop leaves it uninstalled. To get this behavior, set `installationPreference` in the plugin's manifest, `.claude-plugin/plugin.json`, to `"auto_install"`:

```json
{
  "name": "code-reviewer",
  "version": "1.0.0",
  "description": "Internal code review assistant",
  "installationPreference": "auto_install"
}
```